**Should I make `nbf` mandatory in our agent token validation as part of the upgrade? Self-hosted Claude Managed Agents, going up from 0.17.0.**

Wait until you are sure that you won't roll back. Releases 0.17.0 and earlier don't send an `nbf` claim in agent tokens, so a service that requires it would be demanding a claim that the old release never provides.

The new release adds `nbf` and sets it to 15 seconds before `iat`. Because of that offset, a service that limits a token's lifetime should measure it from `iat`. Measuring from `nbf` would make each token look 15 seconds longer-lived.